The Claude Team plan launched on May 1, 2024 with a 200K context window. According to Anthropic, this enables businesses to do three kinds of work. They can process long documents such as research papers and legal contracts, discuss complex topics such as financial forecasting and product roadmapping, and maintain multi-step conversations such as customer support inquiries and project planning discussions. Anthropic said this helps individuals and teams gain deeper insights from their data.